**Questions from an infrastructure team about Claude Platform**

*We already know about self-hosted sandboxes. What does self-hosted Claude Managed Agents add?*
It puts the whole Managed Agents service on your infrastructure, where self-hosted sandboxes cover only the sandboxes. Your agents, their sessions, and the session history are stored there too. The offering launched on November 12, 2026.

*Where do model requests go when we self-host?*
The self-hosted server sends them to the provider of your choice. Anthropic is the default provider.

*How do we get it?*
Access is by request. Contact your Anthropic account team.

*Our organization uses a customer-managed encryption key. How do we learn that it has stopped working?*
Organization webhooks, a beta feature, have two event types for this. When your key management service keeps refusing the key, you receive `external_key.failed`. Once the key works again, you receive `external_key.recovered`.

*Is the text from our older models watermarked?*
As announced on November 16, 2026, Anthropic's text watermark is carried by text that Claude Opus 4.6, Claude Opus 4.5, Claude Sonnet 4.5, and Claude Haiku 4.5 generate on supported platforms. The Claude Help Center article "How Claude marks AI-generated content" lists which platforms those are. Claude Sonnet 4.5 was retired on the Claude API on November 30, 2026, so requests to it there now return an error.

*Can our request settings affect the watermark?*
They can. For those four models, setting `temperature`, `top_p`, or `top_k` to anything other than its default means that the output might not carry the watermark. If a shared client library sets one of these parameters for every team, review it before you assume that all output from Claude Opus 4.6 or Claude Haiku 4.5 is marked.